Extending or shortening the lifetime of a file after it has been uploaded to the Claude Files API is not possible. The duration has to be decided beforehand, based on how long messages will need to reference the file, within the range of 3,600 to 7,776,000 seconds. A PHP developer makes this one-time choice on Anthropic PHP SDK 0.43.0 or later, with no beta header, through the `expiresInSeconds` argument of `$client->files->upload()`.